Staff at a public radio station ask Claude about the broadcast archive through an internal tool server. The station's only sysadmin knows the root certificate behind that link must change, has found three sets of instructions, and can't tell which one is his.

For a running Claude Enterprise MCP tunnel, the choice depends on what was supplied at deployment:

| Supplied at deployment | Procedure |
| --- | --- |
| No certificate | Replace the CA that setup created |
| A certificate authority (CA) and its key | Replace your own CA |
| A server certificate | Replace the CA of your server certificate |

The install method can settle the matter outright. Any install made with `kubectl apply` or Kustomize uses the server-certificate procedure and follows the Helm steps. If the CA was already revoked, the chosen procedure still applies, with a few changes to read beforehand.